**Two routes that stay open after the split**

Inward, words from an untrusted page can land in a web-reading agent's short results, whatever format its system prompt requests, and a coordinating agent can forward them to the agent that makes changes. Outward, the web-reading agent can pass some of what it has read to the search provider through queries, or to sites allowed for `web_fetch`. Both routes remain in the lead/fetcher/writer split of Claude Managed Agents (beta). The inward one is why the writer's tools should stay on `auto` or `always_ask`.